**I'm a one-person shop and don't want to keep a machine running cron. Can Claude review my GitHub repos on a schedule for me?**

Look at Claude Code routines. They fit solo developers who want their own GitHub repositories reviewed on a schedule. You set up a prompt, the repositories and any connectors once, and Claude then runs the routine on managed infrastructure. That makes routines a managed alternative to building a reviewer with the Claude Agent SDK and scheduling it yourself.

Two conditions applied as of the Claude Cookbook recipe "Build a scheduled repository reviewer" (August 26, 2026): routines were in research preview, and they ran on Claude subscription plans.